**Where the signing keys live for Entra and Okta tokens**

Signing keys for an Okta custom authorization server are published at `<issuer>/v1/keys`, where the issuer is `https://YOUR_DOMAIN.okta.com/oauth2/AUTH_SERVER_ID`, and its tokens carry the audience configured on that authorization server. Microsoft Entra ID version 2 tokens are verified with keys from `https://login.microsoftonline.com/TENANT/discovery/v2.0/keys`; their `iss` is `https://login.microsoftonline.com/TENANT/v2.0` and their `aud` equals the client ID. These are the values to validate in a Claude Desktop bootstrap server, the self-hosted HTTPS endpoint that authenticates users and returns their configuration.